# Briefing: Signature Verification for Zoom Team Chat Webhooks

**The rule.** The Team Chat webhook guide in the partner-built Zoom plugin for Claude marks one practice as critical: always verify webhook signatures. Webhooks are the HTTP POST requests that Zoom sends to a chatbot's Bot Endpoint URL.

**The risk.** Without verification, anyone can send fake webhooks to the endpoint. The guide names three possible consequences: unauthorized actions being triggered, denial-of-service attacks, and access to sensitive data.

**What Zoom supplies.** Three headers come with every webhook.

- `x-zm-signature` holds the signature to check, in the form `v0=...`.
- `x-zm-request-timestamp` holds a Unix timestamp.
- `content-type` is `application/json`.

**The check.** Verification takes five steps.

1. Extract the signature and the timestamp from the headers.
2. Construct the message `v0:{timestamp}:{JSON body}`.
3. Calculate the HMAC-SHA256 hex digest of that message, using the secret token.
4. Compare the header signature with `v0=` followed by the digest.
5. Accept the request if the two match and reject it if they do not.

**What the sender sees.** In the plugin's basic webhook handler, an error whose message mentions 'signature' results in HTTP 401 with the error 'Invalid webhook signature'. Any other error results in HTTP 500 carrying that error's message. A request that passes verification but names an event the handler does not support is treated differently: it is logged and answered with HTTP 200 and `{ success: true }`.